**Q: I'm the owner of our company's Claude organization and the chemistry group wants ChEMBL. Where do I turn it on for them?**

Organization owners on Claude Team and Enterprise plans add the ChEMBL connector, which gives Claude access to EMBL-EBI's database of bioactive compounds, from the admin area:

1. Navigate to Admin settings > Connectors.
2. Click "Browse connectors".
3. Click "ChEMBL".
4. Click "Add to your team".

This path differs from the one individual Claude users follow. They open Settings > Connectors, find "ChEMBL" and click "Connect". As the owner, look for Admin settings and the "Add to your team" button.